Two colleagues at a catering company share an agent that builds prep lists. The local server answers on Priya's laptop, where it runs, but Tom's requests to the laptop's office address go nowhere. Priya also notices that her own requests fail when she types `https://`.

Both results follow from how the Docker Compose stack for self-hosted Claude Managed Agents is exposed. It serves plain HTTP, and by default it publishes port 8400 only on the Docker host's loopback address, `127.0.0.1`. The working address on Priya's laptop is:

```text
http://127.0.0.1:8400
```

She shouldn't treat the loopback default as a guarantee on an older Docker. Under some Docker Engine releases before 28.3.3, machines on the host's local network can reach port 8400 too. The stack calls for the latest Docker Engine, and it is intended for development rather than production.